**Running an eval suite against Claude Code in CI**

To test an agent's configuration automatically, a CI job can loop over eval files, feed each prompt to Claude Code non-interactively and check the JSON result:

```bash
for eval in evals/*.json; do
  claude -p "$(jq -r '.prompt' $eval)" \
    --allowedTools "Read,Edit,Bash(make test)" \
    --output-format json > result.json
  ./evals/check.sh "$eval" result.json
done
```

Before the loop, `npm install -g @anthropic-ai/claude-code` installs the tool, and `ANTHROPIC_API_KEY` is supplied from secrets. The job starts on cron `0 2 * * *` and on any pull request changing `CLAUDE.md` or `.claude/**`. Anthropic's AI-native SDLC playbook (August 21, 2026) gives this as its sample file `.github/workflows/agent-evals.yml`.